**Tool annotations listed in mcp-builder**

The mcp-builder skill, from Anthropic's anthropics/skills GitHub repository, tells Claude to set annotations on each tool of an MCP (Model Context Protocol) server. It lists four of them, and each takes the value true or false:

- `readOnlyHint`
- `destructiveHint`
- `idempotentHint`
- `openWorldHint`

Annotations are the last item in the skill's per-tool checklist for Phase 2, following the input schema, output schema, tool description and implementation.